An e-learning authoring company runs its Claude calls on Google Cloud, with every corporate client served from one project. Three clients have been cleared by Anthropic to have their data left unstored, and twenty have not. The quickest fix appears to be switching the setting on for that single project.

On Claude Models on Google Cloud (Google managed), that shortcut is ruled out. Zero data retention (ZDR) on Covered Models is for end customers whose applications Anthropic approved, and on this platform ZDR can cover a whole project. The vendor must keep ZDR off the project that serves end customers who aren't approved.

Since the shared project serves twenty unapproved clients, it stays without ZDR. For the three approved clients, the company asks its account team how to send approved traffic. It should contact that team before accepting the Platform Zero Data Retention terms.